**What does the aia-generation skill in Anthropic's legal plugins do?**

The `aia-generation` skill belongs to the ai-governance-legal plugin in Anthropic's GitHub repository anthropics/claude-for-legal, and it runs an AI impact assessment, abbreviated AIA. The work has five parts: a structured intake about the system, a risk analysis, a regulatory classification for each regime in scope, a policy consistency diff that compares the system with the company's own AI policy, and a recommendation that comes with conditions. The plugin's README says every output is a draft for attorney review and not a legal conclusion, so a lawyer still reviews, verifies and decides.